Permission requests in Claude Managed Agents come through more than one kind of event. A handler that watches a single event type will leave the others unanswered, and a call awaiting a decision needs a `user.tool_confirmation` from the client. The request is signalled by `evaluated_permission` being `'ask'`, and it can show up on three types: `agent.tool_use`, `agent.mcp_tool_use` for MCP tools, and `agent.custom_tool_use` for custom tools. A TypeScript check that covers the full set:

```ts
const needsDecision =
  (event.type === 'agent.tool_use' ||
    event.type === 'agent.mcp_tool_use' ||
    event.type === 'agent.custom_tool_use') &&
  event.evaluated_permission === 'ask'
```